`api_retry` system messages were added to the Claude Agent SDK for TypeScript in version 0.2.77. They are emitted when a transient API error is being retried. Each message exposes four pieces of information about the retry: the attempt count, the maximum number of retries, the delay, and the error status.